A 9x jump in daily usage, measured from the start of structured adoption, is one of two adoption figures in the CircleCI case study. The other is the share of CircleCI's engineering team using the tool, which stood at 90%. Both numbers describe how CircleCI's engineers took up Claude Code.